A report-writing agent for a market research firm sometimes stops mid-sentence, and its loop exits with half an answer. The agent uses the advisor tool (beta on the Claude Messages API, header `advisor-tool-2026-03-01`), where an executor model consults a stronger advisor model, and the loop ends on any stop reason other than `tool_use` or `pause_turn`. A `max_tokens` stop means the output limit cut the response off, and it needs its own handling.

Drop the truncated assistant turn from `messages`, then retry with a higher `max_tokens`. In Python, if the turn was just appended:

```python
if response.stop_reason == "max_tokens":
    messages.pop()  # remove the truncated turn, then retry with a higher max_tokens
```

When the truncated turn contains no `tool_use` block, a second option exists: keep it and continue the response with a new user message. Re-sending it as the last message is a prefill, which Claude 4.6 and later models reject.